An escalation table that names only outside counsel, an insurer or "no further escalation," with no internal tier sitting above the user, is what a solo or small-firm lawyer ends up with after configuring Anthropic's employment-legal plugin. Because such a practice has no hierarchy, escalation is recorded as "consult" instead of "route for approval," and approval-chain questions are dropped or recast as asking when the lawyer seeks a second opinion from a colleague or outside counsel. The plugin's cold-start-interview skill, in the claude-for-legal repository, sets this branch.